**Configuring a load run in the browser with the MCP Inspector**

Suppose the goal is 10 calls in flight at 40 calls per second for 6 seconds, after a 1-second warm-up. In the MCP Inspector web client, those numbers go into the concurrency, rate, duration and warm-up settings. A request count can be set instead of a duration, and leaving the rate blank sends calls as fast as possible. To step through levels of concurrency or rate, enter them separated by commas under **Steps**. All of this lives in the load test panel, which targets the selected tool or a pasted scenario and runs on **Start**.